Before touching any Helm chart, the developer of a chess-coaching app wants a yes-or-no test that her cluster understands the newer sandbox format. The app runs self-hosted Claude Managed Agents on Google Kubernetes Engine (GKE) 1.35.

The first step of moving from the Agent Sandbox add-on's `v1alpha1` API to `v1beta1` is getting GKE to serve both. A cluster earlier than 1.36.3-gke.1767000 is upgraded to that version or a later 1.36 version. GKE can't return to 1.35, which a rollback to release 0.16.0 or earlier needs.

This command is her test:

```bash
kubectl -n cma get sandboxes.v1beta1.agents.x-k8s.io,sandboxclaims.v1beta1.extensions.agents.x-k8s.io,sandboxtemplates.v1beta1.extensions.agents.x-k8s.io,sandboxwarmpools.v1beta1.extensions.agents.x-k8s.io
```

She continues as soon as it returns no error, since sandboxes can stop working until the move ends. A `conversion webhook` error in the first few minutes means that she should retry.